# How to turn a disabled Claude API key back on

The Claude API's Enable API Key endpoint restores an API key that has been disabled. Its route is `POST /v1/organizations/api_keys/{api_key_id}/enable`, and a successful call changes the key's `status` to `active`.

**1. Check that the key qualifies.** Archived keys and expired keys can't be turned back on. If the disabled key is an Admin API key, use the Console, which is the only place where that kind of key can be turned back on.

**2. Put the key's ID in the path.** The single path parameter, `api_key_id`, is a string that holds the ID of the API key. In the command below it comes from the shell variable `API_KEY_ID`.

**3. Send a POST with an empty body.**

```bash
curl https://api.anthropic.com/v1/organizations/api_keys/$API_KEY_ID/enable \
    -X POST \
    -H 'Content-Length: 0' \
    -H 'anthropic-version: 2026-10-21' \
    -H "Authorization: Bearer $ANTHROPIC_API_KEY"
```

`Content-Length: 0` states that no body follows. The `anthropic-version` header is an optional string, set here to `2026-10-21`. Note that the command involves two different values: `API_KEY_ID` identifies the key being enabled, while `ANTHROPIC_API_KEY` is the credential sent in the `Authorization` header.

**4. Confirm the result.** HTTP 200 comes with an `APIKey` object describing the key. Anthropic's example of that object carries `"type": "api_key"` and `"status": "active"`, together with `id`, `name`, `key_type`, `partial_key_hint`, `created_at`, `created_by`, `expires_at`, `principal` and `scope`. Reading `status` from the response shows that the key is on again.